Jason Tangen's talk "What happens when domain experts can finally build" was presented at Code with Claude with a prediction in its billing. The University of Queensland speaker was to address, in the words of the description, "why the next wave of AI products will come from people who've spent decades understanding the problem." This is the talk's advertised argument about who will build future AI products.